`ZoomMtg.inMeetingServiceListener()` registers in-meeting event listeners in Client View, the full-page option of the Zoom Meeting SDK for Web. Its first argument is an event name and its second is a callback that receives `data`. The Zoom plugin in Anthropic's knowledge-work-plugins repository documents four names for it: `onUserJoin` and `onUserLeave` for user events, `onUserIsInWaitingRoom` for the waiting room, and `onMeetingStatus` for changes in meeting status.

```javascript
ZoomMtg.inMeetingServiceListener('onUserJoin', (data) => {
  console.log('User joined:', data);
});

ZoomMtg.inMeetingServiceListener('onUserLeave', (data) => {
  console.log('User left:', data);
});
```